**Q: I'm new to this. Claude made me a widget in a chat, but how do I get it onto my iPad's Home Screen?**

The steps for custom widgets in Claude for iOS (beta on Pro, Max, and Ultra) are the same on iPad and iPhone:

1. Open the Claude app once, so the device receives the widget.
2. Touch and hold the Home Screen and tap "Edit."
3. Tap "Add Widget."
4. Choose Claude and swipe to Widgets in the size you want.
5. Tap "Add Widget," which opens a sheet.
6. Tap "Choose," then tap your widget.
7. Close the sheet by tapping outside it.

A small widget can also appear in StandBy, in CarPlay, and on an iPad Lock Screen.